"Discuss the AI Fluency Course with Claude" is the closing exercise of the Claude Academy course "AI Fluency: Framework and Foundations". The learner uploads a copy of the AI Fluency Framework, available from https://ringling.libguides.com/ai/framework, to Claude and holds a meaningful conversation about the course and the framework. The exercise also serves as the reflection component of the concluding lesson.